**I recorded an interview and I love those subtitles where each word lights up as the person says it. Am I right that Picsart Media Studio can do the transcription and that style of caption?**

You're right. Adding captions is one of the listed uses of Picsart Media Studio, the plugin for creating, editing, and rendering videos and images in Claude. The sample prompt in its marketplace listing asks for both steps together: "Transcribe this interview and add captions that highlight each word as it's spoken."

So one plain-language request covers the transcription and the word-by-word highlighting. As with every Picsart Media Studio result, the captioned video is an editable scene, which means you can refine it and render it again.